An engineering manager at a ticketing startup has noticed that her team skips the security check whenever a deadline is close. Claude Code changes dozens of files in a session, and nobody remembers to scan each one. She wants the check to fire without relying on anyone's memory.

The Semgrep plugin for Claude Code uses a post-tool hook for this, meaning a step that runs automatically after Claude uses a tool. After every file write or edit, the hook runs a Semgrep scan on the changed code, to catch vulnerabilities before they make it into the codebase. The plugin's marketplace listing calls this "a continuous security feedback loop without any manual intervention."

Her developers install the plugin and run `/semgrep-plugin:setup_semgrep_plugin` to configure Semgrep and authenticate. The hook then handles each write and edit.